**`query()` in the TypeScript Claude Agent SDK**

`query()`, imported from `@anthropic-ai/claude-agent-sdk`, runs an agent from an object holding `prompt` and `options`, and its messages are read with `for await`. The init message, with `type` `"system"` and `subtype` `"init"`, exposes `session_id` for resuming later. A message with `type` `"result"` is the final result. Since a single-shot call throws after an error result, the loop is wrapped in try/catch.

```typescript
import { query } from "@anthropic-ai/claude-agent-sdk";

let sessionId: string | undefined;

try {
  for await (const message of query({
    prompt: "Find and fix the bug causing test failures in the auth module",
    options: { maxTurns: 30 }
  })) {
    if (message.type === "system" && message.subtype === "init") {
      sessionId = message.session_id;
    }
    if (message.type === "result") {
      console.log(`Cost: $${message.total_cost_usd.toFixed(4)}`);
    }
  }
} catch (error) {
  console.log(`Session ended with an error: ${error}`);
}
```